**Consistent postmortems across an on-call rotation**

When several engineers take turns on call, a team wants each postmortem built on one template, one set of severity definitions, and one set of rules for blameless language. In Claude Cowork, those standards can live inside a skill that is passed to teammates, so whoever handles the incident produces a matching document. The skill to customize and share is `/incident-response`.